"Start the agent now, look up the customer's plan afterward, then set the spending limit" was the order of operations sketched for an interior-design app that generates shopping lists room by room. The plan lookup is slow, so deferring it seemed harmless.

That order fails in Claude Managed Agents (beta). Spending in a session, the running instance of an agent, is capped by the optional `budget` object (`Budget` in C# and Go), and it can be attached only in the create request. A session created without one can never be given one.

An existing budget can be changed or removed later, which leaves the app two workable designs. It can finish the plan lookup before creating the session. It can also create every session with a starting cap, such as `{"type": "limit", "max_list_cost": {"amount": "125", "currency": "USD"}}` for $1.25 in US cents, and change it when the plan is known.